Why a buyer picked a particular supplier bid is recorded only in the buyer's own language in Anthropic's claude-for-manufacturing plugin. The supplier-bid contract says the explanation is kept verbatim and is never written on the buyer's behalf, so the `supplier-quote-request` skill does not compose one. Giving a reason is not mandatory, and the value can be null. The field for it on the selection record, the plugin's record of a sourcing decision, is `buyer_reason`.